**Asking for a plan review before the work starts**

A developer may want the executor, the model that writes most of the response, to check its plan with the advisor model first. With the Claude API's advisor tool (beta) and a Claude Opus 5.5 executor, that wish goes into the prompt, for example "Consult the advisor before you begin the refactor." Compelling the call is not possible, since `claude-opus-5-5` rejects forced `tool_choice`. So do `claude-opus-5-6`, `claude-sonnet-5-5`, `claude-sonnet-5-6`, `claude-fable-5-1`, `claude-fable-5-2`, `claude-mythos-5-1` and `claude-mythos-5-2`.